**Q: As long as my code calls the right method, any participant in a Zoom Video SDK web session can start a cloud recording, correct?**

No. Calling the method is not enough. The cloud recording guide in the partner-built Zoom plugin, from Anthropic's knowledge-work-plugins repository, lists two prerequisites for cloud recording in the Zoom Video SDK for Web. The first concerns the account: cloud recording must be enabled on your Zoom account. The second concerns the person: the user must have recording privileges, which typically means being the host or a manager. A participant without recording privileges does not meet the second condition, even when the account has cloud recording turned on.